Self-hosted Claude Managed Agents requires access that you request from your Anthropic account team. The access attaches to a Claude Console organization. A member of an organization that already holds it signs in to the Claude Console at https://platform.claude.com and switches to that organization.